Where do the instructions live, and how does each run point at them? A contractor who inherited a bicycle repair shop's diagnostic assistant found only an ID in the code that starts a conversation.

In Claude Managed Agents (beta), behavior is defined on the agent, a separately created, versioned resource. It determines how Claude acts within a session, including the model, system prompt, tools and MCP servers. A session is an instance of that agent in an environment, and its create request refers to the agent in one of three forms, shown here as Python values for the `agent` parameter of `client.beta.sessions.create`:

```python
latest = agent.id
pinned = {"type": "agent", "id": agent.id, "version": 1}
adjusted = {"type": "agent_with_overrides", "id": agent.id, "system": None}
```

The plain string runs the latest agent version. The `"agent"` object fixes a specific version. The `"agent_with_overrides"` object changes parts of the configuration for that single session, in this example by clearing the system prompt.